`evaluated_permission` is the field on Claude Managed Agents tool-use events that reports the outcome of the permission check for a call. Its value is `"allow"`, `"ask"` or `"deny"`. The field appears under any permission policy, not only `auto`, on three event types: `agent.tool_use`, `agent.mcp_tool_use` and `agent.custom_tool_use`. One exception applies: some `agent.custom_tool_use` events do not have the field at all.